Whether you must verify the served model and the retry behavior by hand depends on where your eval runner came from. With your own script for testing a Claude-powered app, both checks are yours to make: confirm the model named in the API response, and confirm that retried requests use jittered backoff and appear in a count. Both are asserted by default in one case, which is a runner built on `runner-scaffold.mjs`, the scaffold used in the `/claude-api` eval workflows.